If a tool-using application on Claude Opus 4.6 needs thinking between tool calls, manual extended thinking (`type: "enabled"` with `budget_tokens`) will not provide it. On this model the Claude API offers interleaved thinking, the name for reasoning about each tool result before the next step, through a single mode. Thinking is off by default on Claude Opus 4.6, so the request has to select that mode explicitly: adaptive thinking, written as `thinking: {"type": "adaptive"}`.